A video rendering shop filters tool output for lines beginning with an internal job code. Quick jobs are caught, but slow jobs that report back later get through, and the developer's lookup table keeps overwriting results.

The filter runs on Inference hooks, where Anthropic sends a Claude Enterprise organization's transcripts to its AI security server for an allow or deny verdict. With async tools, an application can answer a tool call right away and send the output after the conversation has moved on. Each arrives as a `tool_result` block, so several blocks can share one `tool_use_id`.

The API can also add short text for Claude, such as a header in a result or a prefix on each line of late output. Rules that depend on line starts or span lines can miss it, so match inside a line where possible. In Python:

```python
results.setdefault(block["tool_use_id"], []).append(block["content"])
found = "JOB-" in block["content"]
```